**I'm building a dashboard for `thinking_dropped` entries from the Claude API. How should I bucket them?**

Group them by `reason`, because each value points to a different cause:

- `model_binding_mismatch`: the model handling this request cannot read thinking blocks from the model that produced them, for example Claude Fable 5.1 blocks sent to Claude Opus 5.
- `prefix_binding_mismatch`: the history before the block was edited while `prefix_mismatch_behavior` was `"drop_block"`.
- `organization_binding_mismatch`: a Claude Sonnet 5.5 block was sent by an account other than the one that produced it or one linked to it. The Claude API and Google Cloud Vertex AI report this reason.

Send the preserved-thinking beta header on the requests you monitor. Model drops are reported when it is on, and account drops are silent without it.